**Q: Which tools do I hand to the session tool runner in Claude Managed Agents? Everything the agent has, including bash and the file tools?**

Not everything. The session tool runner is the helper in the Python, TypeScript and Go SDKs that executes tool calls on your side. Give it every custom tool that this client is responsible for answering.

If the session uses a cloud environment, never pass it the agent toolset (`agent_toolset_20260401`, the built-in set that includes `bash`, `read`, `write` and `edit`). In a cloud environment Anthropic already runs those commands in the session's sandbox container. A runner holding the toolset would execute the sandbox's commands on your own machine as well, so a shell command meant for the container would also hit your host.